**One-way channels in Claude Code**

A one-way channel is a Claude Code channel (an MCP server that pushes events into a session, in research preview) that carries events in and nothing out. When an alert or webhook arrives, Claude responds inside the session by reading files, running commands, or doing whatever the message calls for. It doesn't send anything back through the channel. To let Claude answer, the channel server has to expose a reply tool.